Whichever client is used, a Files API list filtered to one Claude Managed Agents (beta) session has to state a beta header explicitly. From a shell, the `ant` CLI does so with `--beta`:

```
ant beta:files list --scope-id <session_id> --beta managed-agents-2026-04-01
```

A hand-built HTTP request includes `anthropic-beta: managed-agents-2026-04-01`. SDK code is not exempt: the `client.beta.files` namespace leaves the header out, so a call with `scope_id` must also include `betas: ["managed-agents-2026-04-01"]`. In all three cases the required value is `managed-agents-2026-04-01`.